# Choosing how to make a Claude plugin and what to put in it

A Claude plugin is a folder that packages any mix of skills, MCP connectors, commands, and agents so that people add them together. Three questions settle most of the early choices.

**Do you need to write files at all?** If the plugin is for your own use and you would rather not author files, use "Create a plugin with Claude", which makes a plugin from a conversation. Otherwise, you build the folder yourself, with a manifest at `.claude-plugin/plugin.json` and component directories beside it.

**Which apps must it work in?** Claude Code supports more component types than chat and Cowork do. Agents and hooks, for example, are loaded by only some apps, and certain pieces load only in Claude Code. When the plugin has to serve chat, Cowork, and Claude Code alike, build it from components that all three load, such as skills and commands.

**Should a task be a skill or a command?**

- A *skill* is a `SKILL.md` file in its own folder under `skills/`, with `name` and `description` in its frontmatter. The folder name must match `name`: a skill named `file-expense` lives at `skills/file-expense/SKILL.md`. Skills load in chat, Cowork, and Claude Code, and Claude decides when to load one.
- A *command* is one Markdown file under `commands/` with a `description` in its frontmatter. People in Cowork and Claude Code run it by typing its name, such as `/expense-reports:summarize`.

Pick a command when Cowork or Claude Code users should start the task by name. Expect different behavior in chat, where a command loads as a skill and Claude applies it when the task fits.